Dana, an email designer at a furniture retailer, wants to know whether Claude can put new material into Braze for her or only look things up. She has a fresh email layout, a piece of content to add, and a banner image to upload.

The Braze connector for Claude has limited write support, and it covers three areas: content blocks, email templates, and media library asset uploads. Its listing in the Claude marketplace shows one write tool for each:

```
create_content_block
create_email_template
create_media_library_asset
```

Her layout matches `create_email_template`, her piece of content matches `create_content_block`, and her banner matches `create_media_library_asset`. If she later wanted Claude to build a campaign or a canvas, that would fall outside the stated write support. The listed tools for campaigns and canvases all begin with `get_`.